**Ending a connection with whichever identifier is on hand**

An app holding only a refresh or access token can still end the connection behind it, along with its other tokens, by sending the value as `token`. The exception is an access token from the deprecated `org:billing_attribution` scope. With an `ocon_` ID, `connection_id` ends that single connection, and with a `uprof_` ID, `user_profile_id` ends every connection the app has on the profile. Exactly one of the three goes, with client authentication, to the Claude Platform OAuth (beta) revocation endpoint at `https://auth.claude.com/v1/oauth/revoke`, which accepts `token_type_hint` but disregards it.